`pause_turn` and the missing tool-call response

`pause_turn` is the Claude API `stop_reason` for a paused turn, returned when a server-side tool hits its iteration limit. In the Python SDK's beta tool runner, `client.beta.messages.tool_runner(...)`, such a turn continues but has no tool-call response. `runner.generate_tool_call_response()` returns `None` for it, so code that keeps its own copy of the history appends the assistant turn and no `tool_result` user turn.

```python
result = runner.generate_tool_call_response()
if result is not None:
    history.append(result)
```